A short classification prompt and a complex multi-step analysis call for different thinking allowances on a model like Claude Opus 4.5. Roughly 1,024 tokens is the suggested opening figure for the first, and 16,000 or more for the second. Neither is final: run the requests, look at the results, read `usage.output_tokens_details.thinking_tokens` to learn how many thinking tokens were spent, and adjust. The field being adjusted is `budget_tokens`, part of the deprecated extended thinking mode in the Claude Messages API.